Whether a weak, old or abandoned senior mark, or one in a different class, stands in the way of a new trademark is a question left to an attorney during first-pass clearance. The triage surfaces the similar mark and raises a flag for attorney review, without making the call itself. That is how the clearance skill in Anthropic's IP Counsel plugin (ip-legal, in the claude-for-legal GitHub repository) treats this category of finding.